Olu manages a privacy program and is vetting a new analytics supplier. The supplier's data terms don't say which other companies will touch the data, and they give Olu's company no means of checking anything.

Here Olu's company is the controller, the party reviewing a vendor's Data Processing Agreement (DPA). In that direction the dpa-review skill, in the privacy-legal plugin of Anthropic's claude-for-legal repository, has Claude run a protective review against the controller-side playbook. The skill's view is that vendor DPAs try to give the controller nothing. With no subprocessor list, the controller doesn't know who touches its data, so the skill requires a published current list plus advance notice per the playbook. With no audit rights, the controller can't verify anything, so the skill requires at minimum an independent audit report per the playbook.